A university research lab has a list of chores it hopes Claude can take over on a shared workstation: install analysis packages, run the test suite, crunch a dataset, and sort the result files. A graduate student has begun sketching a separate custom tool for each chore.

All four fall within what the Claude API bash tool is meant for. Claude names a shell command, and the lab's application runs it in a persistent session and returns the output. The tool suits development workflows such as builds, tests and development tools. It covers system automation, including scripts and file management. Data processing fits too: handling files, running analysis scripts and managing datasets. So does environment setup, meaning package installation and configuration. One entry in the request's `tools` list enables it:

```json
{"type": "bash_20250124", "name": "bash"}
```